**Q: Can I push the new Claude Desktop v5.11492.0 keys in our device profile before everyone updates? Old versions just skip keys they don't recognise, right?**

In a device profile they may not. For the keys listed in Claude Desktop v5.11492.0 (2026-11-12), namely `remoteFileDownloads` (beta), `autoModeClassifierModel`, `builtinBrowserClientCertificateHosts`, `enforceConsoleSignInOrgList` and `deploymentLogo`, the instruction was to update all devices first. Older versions on Linux could refuse a profile with any key they did not know, and older versions on Windows refused a profile with only such keys. The settings made in Setup then stopped applying as well.

One key was an exception. `builtinBrowserClientCertificateHosts` lists sites allowed a client certificate in the built-in browser and preview panes. To keep those sites working through the update, it was to be added first on macOS, and in a Windows policy that set other keys.